In an estimated 10 minutes, an educator can pick up a previous AI conversation about assessment design and use it to work toward a comprehensive assignment that both develops and assesses AI Fluency. Claude Academy sets this activity within its lesson "Designing assignments for AI Fluency," where the exercise carries the title "Assignment Architecture."